Dana leads a small team that ships a phone app. She spends much of her week opening a dashboard to see where a release stands, then passing the answer to whoever asked. She wonders whether an AI agent could reach that information and help her keep releases on track.

Her team uses Runway, so the answer is the Runway (runway.team) connector for Claude, which is listed on the claude.com marketplace. Its stated purpose is to "Automate, coordinate, and monitor your team's mobile app releases." The connector suits Dana's problem because it provides AI agents with access to the user's Runway instance, which is where her team's release work is kept. To set it up, she opens the Runway (runway.team) listing on the marketplace and selects Add to Claude.